A site reliability engineer wants a separate helper in Claude Code whose only job is combing through logs. She isn't sure what file to create or where the helper's instructions go.

What she needs is a subagent. In Claude Code, subagents are markdown files in `.claude/agents/` that define isolated assistants for specific side tasks. Each file has two parts. At the top is YAML frontmatter containing a name and a description, plus optional fields for the model and for tool access. Below it comes the body, which becomes that subagent's system prompt. So she adds a markdown file to `.claude/agents/`, gives it a name and description in the frontmatter, sets the model or tool access if she wants to, and writes her log-analysis instructions as the body.